Setup for the February 2024 Claude Cookbook notebook "Retrieval-augmented generation using Pinecone" begins with one install command for four Python libraries, followed by three API keys:

```python
%pip install anthropic datasets pinecone-client voyageai

ANTHROPIC_API_KEY = "<YOUR_ANTHROPIC_API_KEY>"
PINECONE_API_KEY = "<YOUR_PINECONE_API_KEY>"
VOYAGE_API_KEY = "<YOUR_VOYAGE_API_KEY>"
```

`ANTHROPIC_API_KEY` holds the Claude API key. `PINECONE_API_KEY` holds a free Pinecone API key for the vector database, and `VOYAGE_API_KEY` holds a free Voyage AI API key for creating embeddings.